A finance director has downloaded a deal model that Claude built and opened it in Excel. One cell shows an error, another holds a long formula she doesn't follow, and she wants to try a slower-growth case without wrecking the links between sheets.

Claude for Excel lets her work with Claude directly in the spreadsheet. It is available on all paid plans. With the model open in Excel, she can use it to:

- get an instant explanation of any formula
- test scenarios without breaking dependencies between cells
- trace an error to its source

Claude also provides cell-level citations for every calculation, meaning references to the specific cells involved. The workflow has two stages: Claude creates the financial model in a conversation, then she downloads the file, opens it in Excel and continues there with Claude for Excel.